Measuring adoption and engagement in a Claude Enterprise organization is done with reports from the Claude Enterprise Analytics API, which also reports cost and usage. Token usage and cost reports come from a different place, the Usage and Cost Analytics API. A quarterly review that pulls from both doesn't need two permissions, because a single Enterprise Admin API key scope covers them: `read:analytics`.